Teams that prefer scripting to clicking through IAM > Account settings in the AWS console can enable outbound web identity federation from a terminal. The flag must be on before AWS STS `GetWebIdentityToken` will issue tokens for Claude API Workload Identity Federation (WIF). This Python one-liner creates a boto3 IAM client and makes the change:

```bash
python3 -c "import boto3; boto3.client('iam').enable_outbound_web_identity_federation()"
```

The method that does the work is `enable_outbound_web_identity_federation()`.